**Re-opening read access inside a denied region of the Claude Code sandbox**

Sometimes a region blocked by the Claude Code sandbox's `denyRead` setting contains something that should still be readable. Release 2.1.77, dated March 17, 2026, provided a way to grant read access again within those `denyRead` regions. The sandbox filesystem setting that restores the access is named `allowRead`.